**`workflow_run` events for state and progress**

`workflow_run.created`, `workflow_run.status_running`, `workflow_run.status_idle`, and `workflow_run.status_ended` give the state of each workflow run when you rebuild it from a session's listed events in Claude Managed Agents (beta). `workflow_run.phase_started` and `workflow_run.phase_ended` rebuild progress through the run's phases. Two readings need care. A run that paused after an interrupt might still show as running. A run with no status event yet hasn't started running.